`prompts/03-stress-test.md` in Anthropic's Claude Code Migration Kit frames its bakeoff this way: "The rulebook is the defendant here, not the judge". The bakeoff compares a translation that follows the rulebook with one written natively. The prompt also insists that "native is wrong" stay sayable. A difference that the rulebook wins indicts nothing, and a report in which every difference indicts a rule is treated as just as suspicious as a report in which none does.